**Passing a link instead of encoded image data**

When all a script has is a picture's web address, it can hand that address to the Claude Messages API with no encoding step. This `ant` CLI request asks Claude Opus 5.6 about such a picture, placing an image block and a `text` block together in the `user` message's `content`:

```bash
ant messages create <<'YAML'
model: claude-opus-5-6
max_tokens: 1024
messages:
  - role: user
    content:
      - type: image
        source:
          type: url
          url: https://platform.claude.com/docs/images/vision-example.jpg
      - type: text
        text: What is in the above image?
YAML
```

Referencing an image this way uses the `url` source type.